**Reference card: which user event does each `ant` action send to a Managed Agents session?**

A Claude Managed Agents session is steered by events whose types begin with `user.`. With Anthropic's `ant` CLI (these commands use the `beta:` prefix), a person at a keyboard produces them through `ant beta:sessions connect <session-id>`, which attaches the terminal to a session.

| Action in the `connect` terminal view | Event sent |
|---|---|
| Type text and press Enter | `user.message` |
| Press Alt+Enter or Ctrl+J | None, a newline is added to the input |
| Press Esc | `user.interrupt` |
| Answer the **Allow tool call?** prompt | `user.tool_confirmation` |

The approval prompt replaces the input line whenever a tool call is waiting for a decision, which happens with `always_ask`, or with `auto` when no determination was made. It offers **Yes**, **No** and **No, and tell the agent why**. The reason typed after the third choice travels in the event as `deny_message`.

None of these keys is available to a script, because `connect` requires an interactive terminal unless it is run with `--web`. Unattended code works with `ant beta:sessions:events send` to write events and `ant beta:sessions:events stream` to read them. The scripted counterpart of pressing Enter, with the session ID in `$SID`, is:

```sh
ant beta:sessions:events send --session-id "$SID" \
  --event '{type: user.message, content: [{type: text, text: "Summarize X"}]}'
```

Order matters when the script also wants to watch the reply as it happens. The stream only delivers events emitted after it opens, so it has to be opened first and the message sent second.